**Q: If students answer a task directly on a number line or in a fill-in grid, that already counts as their writing space in the `k12-lesson-plan-creation` skill, right? And how tall are answer boxes otherwise?**

Right. In the skill's `lesson.json` (anthropics/k12-teacher-skills), a task answered in a `fill_table` (a grid students write into) or on a `number_line` already has its writing surface.

For other tasks, the `answer_box` block provides writing space after the task. With no `height_pt` set, it sizes itself to the grade band: about 200pt for K-2, about 150pt for grades 3-5, about 130pt for grades 6-8 and about 115pt for grades 9-12.